**MCP server or `curl` for live Claude Platform docs: which comes first?**

*I'm writing instructions for an agent that looks things up in the Claude API documentation, and I need to give it an order of preference.*

Put the Claude Platform docs MCP server first, since it is the recommended route. When its `search_docs` and `get_doc` tools are available in the session, the agent should use them. A web fetch tool or `curl` on the docs URL is the fallback, and two conditions trigger it: the server's tools are not available in the session, or a call to one of them fails. Tell the agent to actually attempt the fetch rather than assume it is blocked. URLs on platform.claude.com that end in `.md` return Markdown.